**Design Note: Reflecting Real-World Complexity When Teaching AI Fluency**

*Context.* This note concerns a unit on the AI Fluency Framework for students who are already experienced with AI. The Framework's four competencies are Delegation, Description, Discernment and Diligence. Claude Academy's course on teaching AI Fluency identifies two approaches that benefit more experienced students by reflecting real-world complexity: non-linear and two-loops.

*Requirement for either design.* The Framework does two jobs. It describes what happens when people work with AI, and it guides them toward better practices. These are its descriptive and normative roles. Students need to grasp both how AI interactions work and how to improve them, so the unit has to address both roles whichever structure it takes.

*Option A: non-linear.* Teaching can start at any competency and move flexibly between them. A session might open with Discernment and turn next to Delegation. No fixed order from Delegation to Diligence is imposed, which is the contrast with the linear approach.

*Option B: two-loops.* Also called the loop-based approach, this option teaches the Framework as nested strategic and tactical processes. The second lesson of the Claude Academy course explores the Delegation-Diligence loop, a framework for responsible design and decision-making in AI collaboration.

*Condition on both options.* Their benefit is for more experienced students. If the class turns out to be beginners who need structure and sequential skill building, the linear approach works best, and the unit should be redesigned around it.